**Q: My logging code for Claude API responses has one branch for "thinking" content, and I ignore everything else thinking-related. Am I missing a case?**

Yes, one. When a Claude API response uses thinking, it can carry two kinds of thinking-related blocks: thinking blocks and redacted thinking blocks. Code that recognizes only the first kind will skip over or mishandle the second if it arrives, so give redacted thinking blocks a branch of their own. Both kinds are described together in the thinking blocks reference in the Claude Platform docs. That reference also explains summaries and signatures, how the blocks stream, and how to send them back.